**Client responsibilities in a multiagent session (Claude Managed Agents, beta)**

A multiagent session asks little of the client: create one session and read one stream. No orchestration code is written. The coordinator agent receives delegation tools automatically and chooses when to hand work to subagents. In the Python SDK, the session is created against the coordinator's agent ID:

```python
session = client.beta.sessions.create(
    agent=agent.id, environment_id=env.id, async_tools={"type": "enabled"},
    budget={"type": "limit", "max_list_cost": {"amount": "2500", "currency": "USD"}},
)
```

The budget amount is in cents, so `"2500"` caps the session at $25.00, workflow runs included.